Resetting a Claude prompt cache entry's clock without paying for any output is possible on Claude Fable 5.2 and 5.1 and Claude Mythos 5.2 and 5.1. During a pause, send the last request again just before the default 5-minute lifetime ends, with `max_tokens: 0`. Only the low-priced cache read is charged, and the timer starts over. This repeat request is the keep-alive, and it pairs with the default marker:

```json
"cache_control": {"type": "ephemeral"}
```